Rehearsal changes at a community theatre go out through Slack, and the stage manager, Alice, has authorized a scheduling agent to post them. Her token currently sits in a config file that the agent never sees.

Claude Managed Agents reads MCP server credentials from a vault, a credential store attached to sessions through `vaultIDs`. The PHP SDK call `$client->beta->vaults->credentials->create` takes the vault's ID, a label, and an `auth` array of type `mcp_oauth` that names Slack's MCP server and holds the token, its expiry and a `refresh` block.

```php
$credential = $client->beta->vaults->credentials->create(
    vaultID: $vault->id,
    displayName: "Alice's Slack",
    auth: [
        'type' => 'mcp_oauth',
        'mcp_server_url' => 'https://mcp.slack.com/mcp',
        'access_token' => 'xoxp-...',
        'expires_at' => '2026-04-15T00:00:00Z',
        'refresh' => [
            'token_endpoint' => 'https://slack.com/api/oauth.v2.access',
            'client_id' => '1234567890.0987654321',
            'scope' => 'channels:read chat:write',
            'refresh_token' => 'xoxe-1-...',
            'token_endpoint_auth' => ['type' => 'client_secret_post', 'client_secret' => 'abc123...'],
        ],
    ],
);
```